A zoo's visitor app looks for one list of references at the end of each reply and finds nothing. The animal fact sheets were sent correctly to `claude-opus-5-6`, as `search_result` blocks in the Messages API with citations enabled. The app is reading the wrong place.

Citations attach to individual text blocks in the assistant's `content`. Each block that draws on a search result has its own `citations` array, while a connecting block may have none. A single answer can cite several results, as in this shortened response with some citation fields omitted:

```json
"content": [
  { "type": "text", "text": "Penguins are fed at noon.",
    "citations": [{ "type": "search_result_location", "search_result_index": 0 }] },
  { "type": "text", "text": " After that, " },
  { "type": "text", "text": "the otter talk starts at one.",
    "citations": [{ "type": "search_result_location", "search_result_index": 1 }] }
]
```

The renderer should walk the blocks in order, print each text, add markers where `citations` exists, and tolerate blocks without it.